**Worked example: a rules-only Medicaid screen with the Claude for Healthcare fraud-detection skill**

An analyst evaluating Anthropic's experimental Claude for Healthcare plugin on a test system wants to see what the fraud-detection skill flags before any model is involved. The reference data is already fetched, and the test claims are already loaded into `corpus.duckdb`.

First the analyst sets the data location. The skill keeps everything that it fetches or produces in `~/.claude/data/healthcare/fraud-detection/`, never under the plugin install path, and `$CLAUDE_HEALTHCARE_DATA` overrides the parent directory. The line below keeps an existing value or falls back to the default.

```bash
cd skills/fraud-detection
export CLAUDE_HEALTHCARE_DATA="${CLAUDE_HEALTHCARE_DATA:-$HOME/.claude/data/healthcare}"
```

Next comes the deterministic floor, the rule-based part of the skill, run by itself:

```bash
node scripts/screen.js "$CLAUDE_HEALTHCARE_DATA/fraud-detection/data-cache/corpus.duckdb" 2026q3 medicaid
```

`screen.js` receives three arguments: the path to the claims database, the reference version `2026q3` and the line of business `medicaid`. The line of business matters because the skill covers both Medicaid and Medicare, with a single `lob` flag routing the NCCI coding-edit tables, state exclusion lists and state policy text that apply to each.

The command writes `$CLAUDE_HEALTHCARE_DATA/fraud-detection/out/run-*/referrals.json`.

A full run through `/fraud-detection` yields more. Its `out/run-<timestamp>/` directory holds three stage snapshots that make up the audit trail, namely `referrals.json`, `adjudicated.json` and `synthesized.json`. It also holds `index.html`, a sortable dashboard that ranks every flagged provider and shows exposure dollars, scheme mix, finding count and top adjudication outcomes. The flagged items are indicators for human investigation and do not establish fraud.